**"Running as root without `--no-sandbox` is not supported"**

"Running as root without `--no-sandbox` is not supported" is the message that `claude-desktop`, the terminal command for the Claude desktop app on Linux (beta), prints as it exits when it was launched as root. The fix is a change of account: log in as a regular user and launch the app from that session.